**Checking a file's name and size in the Claude Files API**

*Our backend gets file IDs back from Agent Skills runs, and I want to log what each file is called and how big it is. Do I have to download the whole thing to find out?*

A download isn't needed for that. The Files API has a separate metadata call, `client.files.retrieve_metadata` in the Anthropic Python SDK. Pass it the file's ID, and the returned object includes `filename` and `size_bytes`:

```python
client = anthropic.Anthropic()
file_id = "file_011CNha8iCJcU1wXNR6q4V8w"

file_info = client.files.retrieve_metadata(file_id=file_id)
print(f"Filename: {file_info.filename}, Size: {file_info.size_bytes} bytes")
```

The size is reported in bytes. When you do want the content itself, that comes from a different call, `client.files.download(file_id=file_id)`.